An unfamiliar content block turns up ahead of Claude's reply in a sailing-trip logbook assistant, hours into a long chat. The developer, who had turned on automatic summarizing weeks earlier, wants to know what happened inside that request.

The block came from threshold compaction, a beta Messages API feature enabled with the `compact_20260112` edit and the `compact-2026-01-12` header. When it fires, the API works through four steps in this order:

1. It detects that input tokens have reached the trigger threshold, which defaults to 150,000.
2. It generates a summary of the conversation so far.
3. It creates a `compaction` block that holds the summary.
4. It continues the response using the compacted context.

All four run on the server within one request. The app's part is to append the response, block included, to its messages.